Opening and closing balances in three forms (Running, Historical and Reversed), each as quantity and dollar value, sit among the 57 raw_data columns of the TRES Finance Ledger Reconciliation report. Beside them are Inflow/Outflow/Fees and Slippage in both units, Realized Gains ($) and Unrealized Gains ($), Check columns, Has Price? and Unit Prices. Identifying fields include Balance ID, Wallet Name/Address, Asset Name/Symbol and Platform. These key columns are listed for API type `RECONCILIATION_LEDGER` in the tres-report-advisor skill's catalog, part of the TRES Finance plugin for Claude Code.